**Recipe: a calendar agent with the Python tool runner**

The tool runner is a Claude SDK abstraction that drives a tool-using conversation to completion. In the Python SDK it lives in the beta namespace, and using it takes three steps.

1. Import `beta_tool` from `anthropic` and put `@beta_tool` above an ordinary function. The helper makes the function runnable as a tool and derives the input schema from its signature.
2. Pass the decorated functions as `tools` to `client.beta.messages.tool_runner()`, along with `model`, `max_tokens` and `messages`.
3. Call `.until_done()`, which returns the final message once the loop completes.

```python
import json

import anthropic
from anthropic import beta_tool

client = anthropic.Anthropic()


@beta_tool
def list_calendar_events(date: str) -> str:
    """List all calendar events on a given date.

    Args:
        date: Date in YYYY-MM-DD format.
    """
    return json.dumps(
        {"events": [{"title": "Existing meeting", "start": "14:00", "end": "15:00"}]}
    )


final_message = client.beta.messages.tool_runner(
    model="claude-opus-5-6",
    max_tokens=1024,
    tools=[list_calendar_events],
    messages=[
        {"role": "user", "content": "What do I have on Monday, March 30, 2026?"}
    ],
).until_done()

for block in final_message.content:
    if block.type == "text":
        print(block.text)
```

This pattern is where Anthropic's "Build a tool-using agent" tutorial finishes. The tutorial proceeds in five stages called rings. After it writes support for multiple tools, parallel calls and errors by hand, its fifth ring folds all of that work into the tool runner.

The tutorial also shows what the switch buys. Its tool runner agent registers both `create_calendar_event` and `list_calendar_events` and produces output identical to the hand-written loop of Ring 3. It needs roughly half as many lines and contains no manual loop. Each tool's schema also sits beside the code that implements it, where the manual rings keep a separate `input_schema` dictionary.